Might a different cloud be more forgiving? A team building a tabletop-campaign narrator, which should recall each party's past quests, keeps getting a 400 when it saves quest notes through the Claude API with two beta headers. One engineer suggests that the same request could pass on Claude Platform on AWS or on Google Cloud.

It would fail there too. The notes live in Claude Managed Agents memory stores, a beta feature for keeping information across sessions. Claude Platform on AWS and Claude Models on Google Cloud (Anthropic managed) apply the Claude API's rule: a memory store call with both `managed-agents-2026-04-01` and `agent-memory-2026-07-22` returns a 400 error.

On all three platforms, the team sends only `agent-memory-2026-07-22` on memory store calls. Amazon Bedrock has a different requirement, since its memory store requests use `managed-agents-2026-04-01`.